The `claims` object sits inside `match` in an Anthropic federation rule and constrains GitHub Actions token claims other than `sub`. Federation rules belong to Workload Identity Federation and determine which workflow runs can authenticate to the Claude API. Here `claims` appears next to `subject_prefix` and `audience` and constrains the token's `repository_owner` claim to `your-org`:

```json
"match": {
  "subject_prefix": "repo:your-org/your-repo:ref:refs/heads/main",
  "audience": "https://api.anthropic.com",
  "claims": {
    "repository_owner": "your-org"
  }
}
```

A constraint on the `ref` claim, written `claims.ref`, goes in the same object.